Prompt caching, the Claude Platform feature that caches prompt prefixes for repeated prompts, happens only during actual message creation. It never takes place in a token counting call, so `messages/count_tokens` cannot be used to put a prompt into the cache. A counting request is still allowed to contain `cache_control` blocks, which means a request prepared for caching can be counted unchanged. The endpoint returns its `input_tokens` estimate without applying any caching logic.